**Troubleshooting Message Batches scripts in the Anthropic Python SDK**

These entries cover scripts that send Claude requests through the Message Batches API, which processes them asynchronously.

**`Request` or `MessageCreateParamsNonStreaming` won't import.** The two types live in separate modules. A batch entry has the shape `Request(custom_id=..., params=MessageCreateParamsNonStreaming(...))` and needs these lines:

```python
from anthropic.types.message_create_params import MessageCreateParamsNonStreaming
from anthropic.types.messages.batch_create_params import Request
```

**`max_tokens` was sized for a one-word reply on Claude Haiku 5.5.** With `claude-haiku-5-5`, thinking is on by default and consumes part of the `max_tokens` allowance. A budget fitted to the word alone leaves no room for it. For a positive/negative/neutral classifier, set `max_tokens=1024`. Effort can be lowered in the same parameters through `output_config`:

```python
params=MessageCreateParamsNonStreaming(
    model="claude-haiku-5-5",
    max_tokens=1024,
    output_config={"effort": "low"},
    messages=[{
        "role": "user",
        "content": f"Classify as positive/negative/neutral (one word): {text}"
    }]
)
```

**The status after cancelling says `"canceling"`.** That value is expected. Calling `client.messages.batches.cancel(message_batch.id)` returns a batch object whose `processing_status` reads `"canceling"`.

**A listing shows only some batches.** The script probably reads `first_page.data` from `first_page = client.messages.batches.list(limit=20)`, and that attribute contains a single page. Looping directly over the `list()` result covers all pages automatically. To stay with manual paging, test `first_page.has_next_page()` and fetch more with `first_page.get_next_page()`. The page object also exposes `first_page.next_page_info()`, and its cursor is available as `first_page.last_id`.